A scientist who wants structured training in bringing AI into their work, and who can spare roughly 3 hours, can take a 40-lesson program on Claude Academy. Its goal is an AI-fluent approach to scientific work. Anyone hoping for a credential should know that no completion badge is awarded at the end. The program is a beta offering named AI Fluency for Scientists.